The Claude Console is where developers begin if they want to offer Claude as a sign-in option. A developer creates an app in the Claude Console and then follows the steps in the docs. The option can be added to a plugin, an app, or a website. Anthropic described this process in the Claude changelog on December 16, 2026, when it announced signing in with Claude, a beta feature for account creation and login only.